Wei sent the product team a detailed account of a customer's trouble with a design tool and heard nothing back. Rereading it, he notices that he never said what he wanted them to do, or by when.

The customer-escalation skill in Anthropic's customer-support plugin reserves a section of its escalation brief template for both. What's Needed calls for a specific ask together with a deadline for resolution or an update:

```
### What's Needed
- [Specific ask — "investigate root cause", "prioritize fix",
  "make product decision on X", "approve exception for Y"]
- **Deadline:** [When this needs resolution or an update]
```

The example asks cover an investigation, a prioritized fix, a product decision and approval of an exception. Wei's case needs a decision, so his brief would name that decision and the date he needs an answer.